`CacheControl`, the prompt caching property in the Claude API C# SDK, appears on more than text blocks. Besides `TextBlockParam`, it exists on tool definitions as `Tool.CacheControl` and at the top level of the request as `MessageCreateParams.CacheControl`. The example below sets the top-level property using the `CacheControlEphemeral` marker type.

```csharp
var response = await client.Messages.Create(new MessageCreateParams {
    Model = "claude-opus-5-6",
    MaxTokens = 16000,
    CacheControl = new CacheControlEphemeral(),
    Messages = [new UserMessageParam { Content = "Hello" }],
});
```